After every season, a ski resort collects a pile of guest survey comments, and a Java job loops over them, asking Claude to categorize one at a time. The developer would rather submit the lot as a group and collect the answers afterwards, but she cannot find classes for that beside `MessageCreateParams`.

The feature is the Batch API, and the Claude API Java SDK gives it a sub-package one level below the message types: `com.anthropic.models.messages.batches`. Four types are imported from there:

```java
import com.anthropic.models.messages.batches.BatchCreateParams;
import com.anthropic.models.messages.batches.MessageBatch;
import com.anthropic.models.messages.batches.BatchResultsParams;
import com.anthropic.models.messages.batches.MessageBatchIndividualResponse;
```

Java wildcard imports do not reach into sub-packages, so an existing `import com.anthropic.models.messages.*;` line will not bring these Batch API classes in. The survey job needs imports that end in the full `batches` package path.